Transcripts for brand guideline generation can come from Gong via MCP (Model Context Protocol), from Granola via MCP, from Notion meeting notes, or from manual uploads. Brand documents can be supplied as PDF, PowerPoint, Word, Markdown or plain text. These are the supported inputs listed by Brand Voice, Tribe AI's plugin for Claude Cowork, for its `/brand-voice:generate-guidelines` command.